**Docusign plugin in the Claude marketplace**

Docusign is a plugin listed in the Claude marketplace at claude.com/marketplace/plugins/docusign. Its tagline reads "Intelligent, secure contract management by Docusign". A user adds the plugin through the "Add to Claude" button on the listing, which opens in a new tab. The same page carries a short description of the plugin and the names of its tools.